**Turning a prose policy into auditable moderation verdicts**

Policy teams write rules in prose, while enforcement has to be consistent, cheap and auditable. One way to bridge that gap is to limit the model to two jobs, translating policy text into deterministic JSON rules and pulling typed fields out of submitted text and images, and to leave the final decision to a rule engine that makes no model calls. A worked Python version of this design appears in the Claude Cookbook under the title "Content policy enforcement with Claude", which came out on August 13, 2026. Its data is made up, so its example rules are not compliance advice.